`inferenceCredentialKind` is a Claude Desktop managed setting with a value `interactive` (Sign in with Google). Release v19.28495.1 (2026-12-15) made that value work with the provider `anthropicGoogleCloud`, which is the `inferenceProvider` value for Claude Models on Google Cloud, Anthropic managed. The release entry also covered 19.28495.0, which some computers got first.